**Two routes to an attorney through the Rocket Lawyer plugin for Claude**

The Rocket Lawyer plugin in the Claude marketplace offers two ways to begin. One starts from a legal question and the other starts from a contract. The comparison below follows Rocket Lawyer's listing.

| | Question route | Contract route |
|---|---|---|
| Starting point | A legal question, or a situation that calls for an attorney's judgment | A contract the user wants reviewed |
| What the user does | Describes the matter to Claude | Uploads the contract and asks Claude to flag anything that looks risky |
| How an attorney enters | The user is matched with a Rocket Lawyer attorney in the user's jurisdiction | If the user wants a second opinion, Claude can escalate straight to that same attorney |
| Booking time | Available without leaving the chat | Available without leaving the chat |

The main difference is who looks at the matter first. On the question route, the user's description leads to a match with an attorney, and the match takes jurisdiction into account. On the contract route, Claude does the first pass by flagging items that look risky. The attorney's second opinion is conditional: escalation is offered for the case where the user wants it.

The routes share an ending. According to the listing, a user who took either one can book time directly with Rocket Lawyer's network of attorneys while staying in the Claude conversation. The listing's own wording is "Whichever route you take, you can book time directly with Rocket Lawyer's network of attorneys, without ever leaving the chat."